Mei maintains a nightly job for an agricultural co-op that should notice when a stored planting guide has been edited. Downloading the whole document every night just to compare it seems wasteful to her.

With the `anthropic_beta_memory` data source in the Anthropic Terraform provider (public beta), she does not need the text. A memory is a text document in a memory store, and two of its attributes are always set whatever `view` says: `content_size_bytes`, the size of the memory's `content` in UTF-8 bytes, and `content_sha256`, a hash of that content. Mei can use `view = "basic"`, which leaves `content` as `null`, and compare these two values with the ones she recorded the night before.

```hcl
data "anthropic_beta_memory" "planting_guide" {
  memory_store_id = "memstore_..."
  memory_id       = "mem_..."
  view            = "basic"
}
```